Customers who write in Spanish, Indonesian and Japanese do not each need a separate support bot. One Claude-based chatbot can serve them all, because Claude's multilingual support is always on in the Messages API and in Managed Agents. Performance varies by language, so the languages that customers use are worth testing. For the build itself, Claude Platform has a use case guide named Customer support agent, which is about creating a customer support chatbot.